The `/kb-article` skill in Anthropic's customer-support plugin ends by having Claude offer four follow-ups once the article is generated. Claude can check the knowledge base for a similar article or adjust the technical depth for a different audience. It can also draft a companion article, such as a how-to to go with a troubleshooting guide, or create an internal-only version with additional technical detail.